# Design note: steering a long Claude Fable 5.1 conversation without rewriting its history

**Context.** Our research agent runs long Messages API conversations on Claude Fable 5.1 through the Claude API. It needs a reminder on each turn and different effort levels for different stages.

**Why earlier content stays fixed.** Prompt cache reads on Claude Fable 5.1 (and Claude Mythos 5.1) cost $0.25 USD per million tokens, 0.025x the $10 base input price. Reading an 800,000-token cached history costs $0.20. That ratio is model-specific: other models charged 0.1x when Claude Fable 5.1 launched on September 1, 2026. Cache write prices were not changed.

Edits also risk errors. Claude Fable 5.1 requests are checked to confirm that nothing ahead of a replayed thinking block differs. For accounts new on or after August 31, 2026, changing `system`, `tools`, or an earlier message makes the replay return a 400 error. On Amazon Bedrock and Claude Models on Google Cloud (Google managed), first use of any Claude model there decides this.

**Decision 1: reminders are turn-scoped system messages.** This beta uses the `mid-conversation-system-clear-at-2026-08-21` header. We add a message like this inside `messages`:

```json
{
  "role": "system",
  "content": "Cite a source for each claim in this answer.",
  "clear_at": "next_user_message"
}
```

It renders for the current turn only and afterward stays in the history at no token cost. Reminders don't pile up, and they invalidate neither the prompt cache nor later thinking blocks.

**Decision 2: effort changes per message.** With the `mid-conversation-output-config-2026-07-01` beta header, a `role: "system"` message carrying `output_config.effort` inside `messages` sets effort for later turns and preserves the prompt cache. The beta covers Claude Fable 5.1, Claude Mythos 5.1, and Claude Opus 5, on the Claude API and on Google Cloud.